"Let Claude audit" was the advice to other builders from ARIA (Adaptive Runtime Intelligence), the factory-maintenance project that won the Best Use of Claude Managed Agents prize at the Built with Opus 4.7 hackathon. Co-builder Idriss Benguezzou explained the practice: ask Claude to find whether anything is wrong with what has already been built before building the next thing. "That loop is underrated," he said.